**Q: I teach middle school math and I'm curious which kinds of diagrams Claude's lesson planning skill draws with a script.**

The `k12-lesson-plan-creation` skill in anthropics/k12-teacher-skills lists them in `rendering/claude-artifact.md`. The figures worth drawing with Python are coordinate planes, number lines, grid or dot paper, bar and line charts, fraction bars, clock faces, labelled shapes, circles and angles. Several come with variations: a coordinate plane may be blank or show a plotted line, points, or a polygon and its reflected image; a clock face may have hands or not; a circle may show a radius, diameter or chord; and an angle has two rays, an arc and its measure. Anything else is built from lines, polygons, circles, arcs, dots and text.